Sprint after sprint, a data platform team signs up for more than it finishes, and planning sessions open with an hour of sorting an unranked backlog. Its program manager asks how to run these sessions differently.

Sprint planning is the meeting where a team commits to work for the next sprint, and the stakeholder-update skill in Anthropic's product-management plugin gives its facilitator four tips. First, come with a proposed priority order instead of asking the team to prioritize from scratch. Second, push back on overcommitment, on the reasoning that "It is better to commit to less and deliver reliably." Third, ensure that every item has a clear owner and clear acceptance criteria. Fourth, flag items that are underscoped or have hidden complexity, such as a small-looking ticket that touches several systems.